**`duration_ms` in Claude Code PostToolUse input**

`duration_ms` is an optional field in the JSON that Claude Code passes to a `PostToolUse` hook, the handler that runs after a tool completes. It reports the tool's execution time in milliseconds. Time spent in permission prompts isn't counted, and neither is time spent in `PreToolUse` hooks, which run before the tool. A value such as `"duration_ms": 12` means the tool executed for 12 milliseconds.